A junior engineer wants Claude to check her code for weaknesses but doesn't know how to phrase the request. Anthropic's "Skills explained" guide (March 5, 2026) offers a sample prompt, beginning "Please conduct a comprehensive security review of this code." It lists vulnerability types to check, including injection flaws, authentication and authorization issues, broken access control and cryptographic failures. For each issue it asks for:

```
Severity level (Critical/High/Medium/Low)
Location in the code (line numbers or function names)
Explanation of why it's a security risk and how it could be exploited
Specific fix recommendation with code examples where possible
Best practice guidance to prevent similar issues
```

A placeholder lets her describe what the code does, its language or framework, and its environment. The prompt also asks about OWASP Top 10 vulnerabilities and dependencies with known vulnerabilities, and it ends, "Please prioritize findings by severity and potential impact."